A team that wants to review a build before members receive it needs uploads to be stored and held back. In the Claude Enterprise Plugins API, that is how a pinned plugin behaves: the new version waits until someone selects it, for example by setting `served_version_id`. Otherwise the version normally goes live as soon as it is stored, and when content scanning is on, this can cost members access to the plugin. The deciding state is the pin, and a pinned plugin cannot be unpinned through the API or in claude.ai.